The dark palette in the artifact CSS of Anthropic's small-business plugin is defined twice with identical values. One copy sits in a media query for a dark color-scheme preference and skips pages marked light; the other applies when the root element is explicitly marked dark. Abridged to two tokens:

```css
@media (prefers-color-scheme: dark) {
  :root:not([data-theme="light"]) {
    --ink: #EDEAE2;
    --paper: #14201C;
  }
}

:root[data-theme="dark"] {
  --ink: #EDEAE2;
  --paper: #14201C;
}
```